**I'm new to this. If I ask Claude for a gift idea using Shopping by Supraise, what do I actually see?**

You see real products, displayed as product cards right in the chat. With the Shopping by Supraise plugin, you can ask Claude either for a specific product or for a gift idea, and the results come from one search. The cards show photos, prices from each seller, ratings and a short summary. If you asked for a coffee grinder, for example, the cards would let you look at the items, see what each seller charges and check the ratings before leaving the conversation.